A display name, a meeting password and a personal link name are stored in the Zoom Meeting SDK for Linux as `userName`, `psw` and `vanityID`, each typed `const zchar_t*`. The customer key (`customer_key`) and webinar token (`webinarToken`) use that same type, whereas the meeting number is a `UINT64` called `meetingNumber`. Starting with video or audio off is set by the booleans `isVideoOff` and `isAudioOff`. The partner-built Zoom plugin's Linux reference shows all of these as members of the struct `JoinParam4WithoutLogin`.